**Q: If a Claude Code skill sets `effort` in its frontmatter, does my whole session stay at that level afterward?**

No. A skill's `effort` applies until the end of the turn that the skill runs in. The exception is a skill that runs in a forked subagent with `context: fork`, where the level applies for that subagent's run:

```yaml
---
effort: high
context: fork
---
```

Subagents follow a similar rule. The `effort` in a subagent's markdown file applies while the subagent runs, unless its invocation overrides it.

In either case, a set `CLAUDE_CODE_EFFORT_LEVEL` environment variable applies instead of the frontmatter level, and a `maxEffortLevel` setting or organization effort cap still limits it.